# Troubleshooting Web Search and Web Fetch in Claude Desktop on 3P

These entries apply to Claude Desktop on 3P, the desktop app configured to run inference through a third-party provider.

**Search is missing on Amazon Bedrock.** Bedrock has no native search. Add a search provider, and confirm that its host is reachable through both the firewall and the proxy.

**Search is missing on Google Cloud.** Native search is supported there, as it is on Microsoft Foundry, but a Google Cloud organization policy turns it off by default. Allow it in Google Cloud first.

**Search works for some users and not others.** Network paths differ. Test web search before rollout on each operating system in use and on each network people work from, such as the office and home.

**Search fails behind a proxy that requires sign-in.** The app has no way to ask for a proxy username and password. A proxy with sign-in, NTLM for example, calls for extra testing. You may need a local forwarding proxy on each device that signs in to the corporate proxy. Hosting a remote MCP (Model Context Protocol) search server yourself is another option.

**Claude cannot open a page in Chat or Cowork.** Web fetch in those two parts of the app reaches only hosts listed in `coworkEgressAllowedHosts`. Add the host to the list if it should be available.

**Code fetched a host that is not on the list.** This is expected. In Code, `coworkEgressAllowedHosts` does not block fetches to other hosts.